**Checks that client machines still send to Anthropic behind Claude apps gateway**

Deploying Claude apps gateway doesn't end all contact between developers' machines and Anthropic. Each Claude Code CLI continues to make version checks and WebFetch hostname checks against Anthropic. Plugin marketplace requests are controlled by different switches and need separate handling. To stop the hostname checks and the version checks, an administrator sets `CLAUDE_CODE_DISABLE_NONESSENTIAL_TRAFFIC=1` together with `skipWebFetchPreflight: true`.